**Knowing what comes back when a script shuts off a key**

Tomasz is building an internal admin tool for a publishing house. One button should permanently disable a Claude API key, and before writing the code that handles the reply he needs to know what kind of object a successful call returns and how settled the interface is.

The call he needs is Revoke API Key, `POST /v1/organizations/api_keys/{api_key_id}/revoke`. It belongs to the beta organization section of the Claude API reference, so Tomasz labels his integration as built on a beta endpoint. On success it returns a `BetaAPIKey` object, which describes the API key and in the example 200 response includes fields such as `id`, `name` and `status`. His tool can parse the reply as that object. He also adds a confirmation dialog to the button, since a revoked key can't be restored.